# Tracking credential IDs in a Claude Tag inventory

Suppose you keep a table that maps each outside service to its credential in a Claude Tag Bundle, the container of secrets that Claude uses from Slack. The Claude Tag API (beta, for Claude Enterprise organizations only) addresses a credential by its own ID, such as `apc_01SvpyRQK3nN6eH9uhRA7n1q`, together with the Bundle's `capp_` ID. Three events decide whether a row stays accurate.

**Your system rotates the secret through the API.** The row needs no edit, since the ID survives an API update.

**A person replaces the secret in claude.ai.** The row goes stale. The credential now has a different ID, and requests with the stored one return `404`. Listing the Bundle's credentials reveals the replacement, as in this Python loop:

```python
import anthropic

client = anthropic.Anthropic()

credentials = client.beta.organization.claude_tag.bundles.credentials.list(
    "capp_011CZkZjLP1cWxj5EtMmdgbq"
)

for credential in credentials:
    print(credential.id, credential.display_name)
```

**Your system deletes the credential.** The delete response names the credential that was removed, which tells you which row to drop:

```python
deleted = client.beta.organization.claude_tag.bundles.credentials.delete(
    "apc_01SvpyRQK3nN6eH9uhRA7n1q",
    bundle_id="capp_011CZkZjLP1cWxj5EtMmdgbq",
)

print(deleted.bundle_credential_id)
```

An inventory service in another language reads the same value under another name. C# and Go call it `BundleCredentialID`, PHP calls it `bundleCredentialID`, and Java calls it `bundleCredentialId`.

The list also includes credentials that people added outside the API. Some may be read-only, marked by `read_only` set to `true`. The delete call above isn't available for those, so they are deleted in claude.ai, and a later listing shows that they are gone. Confirm the row before any delete, because a deletion can't be undone.